Generating a lengthy report through the Claude API usually means a high `MaxTokens`, and a Go program that requests it in one non-streaming call takes a risk. Certain networks might cut a connection that has carried no traffic for a period of time, in which case the request fails or times out and no reply from Anthropic arrives. A longer request timeout is a possible choice in the Anthropic Go SDK, yet the idle connection remains exposed. The recommended route for such long-running Messages requests is to stream them by calling `client.Messages.NewStreaming()`.